Halfway through connecting an internal HR help bot to the Claude API with its Azure identity, a developer finds he lacks rights in the company directory. He wants to file one access request that covers everything.

The setup is Workload Identity Federation (WIF) with Microsoft Entra ID, which swaps an Entra token for an Anthropic access token. His checklist is:

- An Azure subscription with permission to assign managed identities, or to configure Entra Workload Identity if the bot runs on Azure Kubernetes Service (AKS).
- Permission to create one app registration and service principal in the Entra tenant, which serve as the shared Claude API audience.
- The Entra tenant ID, found in the Azure portal under **Microsoft Entra ID → Overview → Tenant ID**.
- Permission to create service accounts, federation issuers, and federation rules in the Claude Console for his Anthropic organization.

He should also be familiar with those three WIF concepts.